**Q: We embed Claude Code in our own service, and every session gets a separate config directory. The project folder names built from the full path are awkward. Can we pick the name?**

Yes, on Claude Code v2.1.234 or later. Set the `CLAUDE_CODE_PROJECT_DIR_NAME` environment variable together with `CLAUDE_CONFIG_DIR`:

```bash
CLAUDE_CONFIG_DIR=/srv/tenant-a CLAUDE_CODE_PROJECT_DIR_NAME=work claude
```

Normally the `<project>` folder under `projects/` takes its name from the entire working directory path. With both variables set, Claude Code puts that session's transcripts and auto memory under the name you supplied. A host like yours, which gives each session its own config directory, is the case this option suits. If `CLAUDE_CONFIG_DIR` is unset, Claude Code ignores the name.